Claude Tag, the Claude product in Slack, produces usage in five ways that the legacy Claude Enterprise usage report tells apart: direct messages (`dm`), someone addressing Claude in a channel or thread (`engaged`), Claude watching a channel on request (`monitoring`), Claude answering unaddressed (`proactive`), and a scheduled routine running (`scheduled`). More categories may be added, so code should tolerate unknown values. Usage from outside Claude Tag gets null. Request the split with `group_by[]=claude_tag_category` on the Claude API's `GET /v1/organizations/analytics/usage_report` using a `read:analytics` key, and read it from `claude_tag_category`.